**I want an overnight Claude Managed Agents job with nobody watching. With `auto` on, it can't stall waiting for approval, right?**

It can. The `auto` permission policy lets the server run or deny a call, but when the server reaches no determination, the session pauses exactly as it does under `always_ask`. The call waits until your client sends a `user.tool_confirmation` event, so an unattended job still needs code that answers approval requests:

```json
{ "type": "user.tool_confirmation", "tool_use_id": "sevt_abc123", "result": "allow" }
```

A pause normally emits `session.status_idle` with `stop_reason.type: requires_action`. Async tools are the exception: only the call that asks for confirmation waits, and `session.status_idle` might not be emitted. The tool-use event's `evaluated_permission` value of `"ask"` marks the call that needs your answer.